One token endpoint at a video hosting company receives several kinds of JWT. A developer adding access for customers' agents wants to know what the header of an agent's JWT looks like, to write the type and signature checks.

For Claude Managed Agents, that JWT is a workload authorization grant, which identifies an agent and its organization. Grants are in beta and available by request. A decoded header looks like this:

```json
{
  "alg": "ES256",
  "typ": "oauth-wag+jwt",
  "kid": "key-..."
}
```

The server checks that `typ` is `oauth-wag+jwt`. The `kid` value identifies which of the issuer's keys verifies the signature. The grant's `alg` must equal that key's `alg`, currently `ES256`, and the server must never accept `none` or an HMAC algorithm.